Anthropic's binder-gauntlet back-tests page names two charge descriptors on which a miniprotein design deserves a closer look: the fraction of charged residues (D, E, K, R) and the size of a charged surface region, positive or negative. The trigger is a design that lies beyond every protein in the page's public reference panel on either one. Its reason is that large charged patches are a recognised flag for non-specificity and clearance in antibodies. The page cautions that this flag is untested for the miniprotein format.